# Weak and Strong Prompts for the Ralph Loop Plugin

The Ralph Loop plugin feeds Claude Code the same prompt on every iteration until the task is done. One of the principles in its README is that operator skill matters: success depends on writing good prompts, not just on having a good model. The README names four prompt-writing practices.

**Clear completion criteria.** The weak version is "Build a todo API and make it good." The strong version lists checkable conditions and ends with the completion promise, the phrase that signals completion:

```markdown
Build a REST API for todos.

When complete:
- All CRUD endpoints working
- Input validation in place
- Tests passing (coverage > 80%)
- README with API docs
- Output: <promise>COMPLETE</promise>
```

**Incremental goals.** "Create a complete e-commerce platform." is the weak prompt. The better one splits the job into phases, each with tests: user authentication, product catalog and shopping cart.

**Self-correction.** In place of "Write code for feature X.", the README recommends test-driven development (TDD): write failing tests, implement the feature, run the tests, debug and fix failures, refactor if needed, repeat until all are green, and output the promise.

**Escape hatches.** Setting `--max-iterations`, for example to 20, prevents an infinite loop on an impossible task. The prompt should also say what to do if stuck, such as documenting blockers, listing attempts and suggesting alternative approaches after 15 iterations.

The README's other three principles are iteration over perfection, persistence wins (the loop handles retry logic automatically) and failures are data. The last holds that "deterministically bad" failures are predictable and informative, and can be used to tune prompts.